Priya builds tutoring software for a language school and wants lessons to appear inside her own Windows window instead of Zoom's standard one. She isn't sure what to set up first when a call connects.

The Zoom Meeting SDK for Windows calls this Custom UI mode: the app supplies the window and the SDK draws video into it. The partner-built Zoom plugin in the anthropics/knowledge-work-plugins repository gives this creation order during meeting connect:

```cpp
CreateCustomizedUIMgr(&pMgr);                               // global, creates the manager
pMgr->SetEvent(&listener);                                  // destroy notifications
pMgr->CreateVideoContainer(&pContainer, hParentWnd, rc);    // rendering surface
pContainer->SetEvent(&containerListener);                   // layout/render events
pContainer->Show();                                         // appearance, with SetBkColor()
pContainer->CreateVideoElement(&pElement, type);            // render slots
```

The manager creates the container, and the container creates the video elements, which are the slots where video is drawn. Priya configures appearance with `Show()` and `SetBkColor()` before she adds those slots.